Scrolling through container output, an engineer at a marina booking service sees a message saying that the certificate was reloaded and nearly marks the ticket as done. The timestamp, though, is from before today's repair.

That entry doesn't count. On a Docker Compose install of a Claude Enterprise MCP tunnel, the proxy (`mcp-proxy`) writes `TLS certificate reloaded` when it picks up a new server certificate. After setup adds a certificate authority (CA) and the `openssl verify` check prints `OK`, rerun this from the deployment directory:

```bash
docker compose logs --since 1h mcp-proxy
```

Keep repeating it until the line appears with a time later than the moment setup ran. If 2 minutes pass without such a line, create the proxy and tunnel client containers again instead. For research preview tunnels, the procedure is valid on release 3.0.0 or later only.